Letting a user choose several options at once, for instance one or two favorite colors, takes an array property in MCP form mode elicitation under the 2026-07-28 Model Context Protocol specification. `minItems` and `maxItems` bound the count, and any `default` is written as an array. Plain options go in an `enum` of strings inside `items`, while labeled options go in `anyOf` there, not the `oneOf` used for labeled single choices. This property type is the multi-select enum.

```json
{
  "type": "array",
  "title": "Color Selection",
  "minItems": 1,
  "maxItems": 2,
  "items": { "type": "string", "enum": ["Red", "Green", "Blue"] },
  "default": ["Red", "Green"]
}
```